**Is the credential type `"oauth"` or `"oauth2"`? I'm storing an MCP server login in a Claude Managed Agents vault from Ruby.**

Neither: the value is `"mcp_oauth"`. Set it as `type` inside the `auth` hash. It appears when you create the credential with the beta call `client.beta.vaults.credentials.create`, next to fields such as `mcp_server_url`, `access_token` and `expires_at`.

The same line appears again when the credential is updated, even though the credential already exists:

```ruby
client.beta.vaults.credentials.update(
  credential.id,
  vault_id: vault.id,
  auth: {
    type: "mcp_oauth",
    access_token: "xoxp-new-...",
    expires_at: "2026-05-15T00:00:00Z",
    refresh: {refresh_token: "xoxe-1-new-..."}
  }
)
```

Keep it distinct from the other `type` key deeper in the credential. That one sits under `refresh` in `token_endpoint_auth` and takes a value such as `"client_secret_post"`.